**Q: Curious how Anthropic wants Claude Fable 5.1 to divide labor between thinking and the reply when it produces, say, a large dataset.**

Anthropic's long-output note, appended to the user message for Claude Fable 5.1 at `xhigh` or `max` effort, assigns each space its own job. For a multi-section document, a large table or dataset, or a complete code file, reasoning space is for reasoning: understanding the request, checking the inputs the answer depends on, and settling the structure and other difficult decisions. Output space is for writing the deliverable. The note also warns against doing the writing twice:

```text
Composing an entire output or deliverable in full as reasoning and then again as a reply would double the length of the turn without improving the result, so don't do that.
```

It adds that drafting an output multiple times is usually unnecessary.